Suppose a client of the Claude API receives status 200 together with this JSON:

```json
{"id": "invite_015gWxCN9Hfg2QhZwTK7Mdeu", "invite_id": "invite_015gWxCN9Hfg2QhZwTK7Mdeu", "type": "invite_deleted"}
```

It means that the pending organization invite `invite_015gWxCN9Hfg2QhZwTK7Mdeu` was deleted. The `id` key is deprecated and merely mirrors `invite_id`, which is the one to read. A body like this is the sample success response of Delete Invite, the endpoint reached with `DELETE /v1/organizations/invites/{invite_id}`.